**Q: I thought Claude's API only returned prose, so my Java plan was to scan the text for phrases like "look up the weather" and trigger my code from that. Is there a cleaner approach?**

There is, and it's called tool use. Tool use with Claude integrates external tools and functions directly into the model's responses. When appropriate, the model can output instructions for calling a tool, complete with parameters, instead of producing plain text.

You describe each tool with a JSON schema. The model relies on those schemas to determine when to use a tool and how to use it. For a weather lookup, the schema might define a location and a temperature unit as parameters, and your application calls the function when the response requests it. The Anthropic Java SDK supports this feature.